# Troubleshooting: a Claude connector isn't ready for Enterprise Managed Auth

Enterprise Managed Auth connects an organization's users to an MCP server without an OAuth consent screen for each person. If your connector can't yet use it, compare your setup with these cases.

**Your authorization server relies on Dynamic Client Registration.** DCR isn't supported for this feature. Claude has to be registered either through a Client ID Metadata Document or through a client that Anthropic set up for your server's URL.

**You entered a client ID and secret in the developer portal.** Enterprise Managed Auth sign-ins don't use those credentials. Write to `mcp-review@anthropic.com`, giving your listing's name and its exact server URLs. Leave the secret out of the email.

**Protected Resource Metadata discovery is missing.** The MCP server must implement MCP authorization, and Protected Resource Metadata discovery is part of that prerequisite. It must also satisfy Claude's authentication requirements before you add the feature.

**Your server is authless.** The feature doesn't apply to authless servers. A server that uses lazy authentication is a different case, and Enterprise Managed Auth works with it.

**The customer's plan doesn't include it.** Availability covers the Claude Team and Enterprise plans.

**Your directory listing isn't marked as supporting it.** Check whether the listing is Verified, because Anthropic marks only Verified listings. Declaring support on the listing is also one of the developer's steps.